**After restarting my machine, most of my Claude Code background sessions look failed, but one sits under `Needs input`. Why is that one different?**

Agent view, the research-preview screen opened with `claude agents`, puts a session under `Needs input` after a shutdown in two situations. In the first, Claude had already ended its turn in the background and was waiting for you to answer, fix, or retry something. In the second, you had attached to the session (entered its full conversation) after such a turn and typed your answer, and Claude was still working on that answer when the machine went down. Any other session that was running shows as failed or stopped, depending on when it last made progress.